**Check for memory before moving a sandbox in-house on AWS or Google Cloud**

Before switching an agent from Anthropic's container to your own, find out whether its sessions rely on stored memory. On Claude Platform on AWS such a session would be refused at creation once it targets a self-hosted environment, and Claude Models on Google Cloud (Anthropic managed) doesn't support that pairing either. The Claude Managed Agents (beta) setup that keeps memory stores attachable on these two platforms is an environment with `config.type: "cloud"`.